**Checklist: constants to record before swapping Claude Haiku 4.5 for Claude Haiku 5.5**

Applications collect model-specific numbers in truncation logic, dashboards and prompts. Before a migration, find each one and write its old and new value.

- [ ] **The deadline.** Claude Haiku 4.5, released October 15, 2025, still serves requests under the status Active (legacy). It will be retired no sooner than October 15, 2026. Record that as an earliest date rather than a fixed shutdown. Claude Haiku 5.5 is the current Haiku model and the suggested destination.
- [ ] **The input ceiling.** Search for code that trims prompts to 200K tokens. The context window of Claude Haiku 5.5 is 1M tokens.
- [ ] **The output ceiling.** A 64K limit in your code reflects Claude Haiku 4.5. On the synchronous Messages API, Claude Haiku 5.5 allows 128K.
- [ ] **The knowledge date.** Background text added because Claude Haiku 4.5 is most reliable through Feb 2025 deserves a second look, since the reliable knowledge cutoff of Claude Haiku 5.5 is Jun 2026.
- [ ] **Base prices.** Dashboards that multiply by $1 for input and $5 for output per million tokens (MTok) describe the legacy model. Claude Haiku 5.5 starts from $0.10 / MTok input and $0.50 / MTok output; keep the word "from" in any forecast.
- [ ] **Prompt caching prices.** The dollar figures $1.25 / MTok (5-minute write), $2 / MTok (1-hour write) and $0.10 / MTok (read) belong to Claude Haiku 4.5, where both kinds of write exceed the $1 base input rate. Label them with the model name so that nobody applies them to Claude Haiku 5.5.